Some privilege log entries turn on a subjective test: the dominant purpose is unclear, contemplation of litigation is borderline, legal and business content are mixed, or a third party's presence is ambiguous. For these, the instruction to Claude is to leave the privilege designation in place and attach a ⚠️ flag so that the attorney makes the call. Quietly concluding that the threshold was not met is ruled out. Anthropic's privilege-log-review skill, in the litigation-legal plugin of the claude-for-legal repository, names this its "three-state rule".